**Q: I set up a pacemaker protocol last week with the clinical-trial-protocol skill, and now I want to run initialization again. What happens to the metadata that's already sitting there?**

Claude asks you what to do with it. In the clinical-trial-protocol skill from Anthropic's anthropics/healthcare repository, the initialization step has a rule for the case where `waypoints/intervention_metadata.json` already exists. Claude is told first to display the existing intervention information and then to ask: "Intervention metadata already exists. Do you want to: (a) Continue with existing intervention, (b) Create new intervention, (c) Update existing metadata?" It then handles the file according to your answer. For your pacemaker, (a) carries on with it, (c) updates its metadata, and (b) creates a new intervention.